The Claude Files API stores a file once so that later Messages API requests can point to it. After an upload, the file has an identifier, and a request places that identifier in the `file_id` field of a content block. The file does not need to be uploaded again, however many API calls use it. In TypeScript, where `uploaded` is the object returned by the upload call, a reference looks like this:

```typescript
{ type: "document", source: { type: "file", file_id: uploaded.id } }
```